**Decision guide: which request rule applies to my client?**

A team on Claude Models on Google Cloud (Google managed) that enables Resumable Messages (beta, header `resumption-2026-10-08`) can work out its obligations with three questions. In this feature, a turn that stops early can return a resumption token, and a resuming request sends that token to continue the turn.

**Is the request part of a Google Cloud batch prediction job?**
If so, resumption is out. A request in such a job is given no resumption token, and it can't submit one either. Run any turn that you expect to resume outside the batch job.

**Does the request use prompt caching?**
The two rules below are conditional on prompt caching. Without it, neither the field order rule nor the fixed `max_tokens` rule is called for.

**How is the request body built?**

| Client | Rule with prompt caching |
|---|---|
| Python SDK | Hold `max_tokens` at one value for the whole turn |
| Go SDK | Hold `MaxTokens` at one value for the whole turn |
| Java SDK | Hold `.maxTokens()` at one value for the whole turn |
| PHP SDK | Hold `maxTokens` at one value for the whole turn |
| Any other client, including hand-built JSON | Place `messages` before `resumption` and before any other top-level field that changes during the turn |

For the four named SDKs, the constant token limit replaces field ordering. For other clients, the order applies to every request body in the turn, not only the resuming ones. Fields that a resuming request may change include `max_tokens`, `stream`, `server_timeout_minutes` and `service_tier`, so whichever of these you vary goes after `messages`.